# Briefing: how upload rules behave in the Claude Office add-in

The `access_policies` setting of the Claude Office add-in, documented in the claude-for-msft-365-install plugin of anthropics/financial-services, knows two resource types. `open_file` is the document currently open, and `uploaded_file` is a file attached to the conversation. Every action slug can be scoped to `open_file` or written with no resource at all, but `uploaded_file` is evaluated only for the `file.upload` action.

**The two types are independent.** A rule denying `addin.access` for a label on `open_file` leaves users free to upload that same document into another one, and an upload rule does not keep the add-in from running on it. Covering a label both ways takes one statement per resource type.

**Unreadable labels are refused.** As soon as any statement targets `uploaded_file`, an attachment whose Microsoft Purview label cannot be read is rejected rather than let through. That includes Purview-encrypted packages and legacy `.xls`, `.ppt` and `.doc` files; anyone who must upload a legacy format has to convert it first. The open document has a parallel safeguard. A feature named in an `open_file` statement is held off until the label has been read, regardless of whether the document matches, and it remains off when the label is unreadable.

**Unlabeled files can be refused by presence.** The `exists` operator set to `false` matches files without a label:

```json
{
  "effect": "deny",
  "action": "file.upload",
  "resource": {
    "type": "uploaded_file",
    "identifiers": [{ "type": "mip_label_guid", "exists": false }]
  }
}
```

On uploads this also catches formats that cannot carry a label, among them images, CSV and plain text. Administrators should hear this in advance, because a screenshot will be refused.